Andre starts tasks in Claude Code on the web during his commute and finishes them in his terminal at the office. Each time he brings a session over, he sets the branch's upstream by hand, and he then approves one harmless git command after another.

Moving a session from the web to the CLI is called teleporting, which Claude Code 2.0.24 (October 20, 2025) introduced. Claude Code 2.0.41, released November 14, 2025, removed friction on both of Andre's points. Teleporting a session from the web began to set the upstream branch automatically, so his manual step is no longer needed. The release also allowed more safe git commands to run without approval. That change covered safe commands, not git in general. Later, 2.0.47 (November 19, 2025) improved error messages and validation for `claude --teleport`.